A technical writer finds a confusing page in the Model Context Protocol (MCP) documentation and a bug in one of its SDKs on the same afternoon. She wants to understand who actually looks after each of these things.

MCP divides responsibility by role. Core Maintainers, who drive overall direction, and Lead Maintainers, who make final decisions, are responsible for every aspect of the project: documentation, issues, suggestions for content and all other parts under https://github.com/modelcontextprotocol. Maintainers have a narrower remit. Each one handles documentation, issues and content suggestions for their own area, such as an SDK or a Working Group.

Her SDK bug therefore sits with that SDK's Maintainers, while the Core and Lead Maintainers answer for the project as a whole. Maintainers are also encouraged to join in general maintenance of the MCP projects beyond their own area.